**Q: Python SDK, Claude with tools. I only want the last answer and don't care about the steps in between. Shortest way?**

Build a tool runner (beta) with `client.beta.messages.tool_runner(...)` and call `until_done()` on it. The runner executes the tools Claude requests, and `until_done()` hands you the final message directly, so you don't write a loop over intermediate messages. Here `get_weather` and `calculate_sum` are functions you've defined with the `@beta_tool` decorator:

```python
client = anthropic.Anthropic()
runner = client.beta.messages.tool_runner(
    model="claude-opus-5-6",
    max_tokens=1024,
    tools=[get_weather, calculate_sum],
    messages=[{"role": "user", "content": "Weather in Paris? And 15 + 27?"}],
)
final_message = runner.until_done()
for block in final_message.content:
    if block.type == "text":
        print(block.text)
```

The last three lines print only the text blocks of that message.